`content_block_delta` is the Messages API's streaming delta type, and it is not the one that Claude Managed Agents live previews send. Live previews, which deliver assistant text while the model is generating, use a wire format of their own whose delta type is `content_delta`:

```json
{"type": "event_delta", "event_id": "sevt_01abc...", "delta": {"type": "content_delta", "index": 0, "content": {"type": "text", "text": "Here is the summary"}}}
```

An accumulator written for Messages API streaming therefore needs changes before it can handle these events.